`base44-cli` is the skill in the Base44 plugin for Claude that covers the base44 CLI, the command-line interface for Base44 projects. According to the plugin's marketplace listing, the CLI "is used for EVERYTHING related to base44 projects". The listing names resource configuration (entities, backend functions, realtime actors and AI agents), initialization, and actions such as resource creation as examples of that scope.